**Same client object or a different one? I have a working `client.messages().create(...)` call in Rust and now need a Claude API beta feature.**

Keep the client you built with `Client::from_env()` and change the path you call on it. In the `anthropic` crate, the Claude API's Rust SDK, beta Messages requests go through `client.beta().messages()`. That path takes the types in `anthropic::types::beta::messages`, so your imports move as well:

```rust
use anthropic::types::beta::messages::{BetaMessageParam, MessageCreateParams};

let params = MessageCreateParams::new("claude-opus-5-6", [BetaMessageParam::user("Hello")], 16000)
    .add_beta("server-side-fallback-2026-07-01");
let message = client.beta().messages().create(params).await?;
```

The `add_beta()` call names the beta feature and adds its header. Here it names server-side refusal fallbacks, which also need `.fallbacks(...)` on the params. The Rust SDK is itself in beta, so a minor release can change this interface.